**The first customer to link under Linked billing**

Suppose an engineer wants Acme's Claude organization to pay for the Claude API requests that an app makes for Acme. The feature for this is Linked billing, where a customer approves the app on Anthropic's pages and requests are then billed to that customer. In Anthropic's documented path, the first link and the first billed requests involve a test customer. Linked billing is part of Claude Platform OAuth, prerelease beta software whose details can shift and which might be unsuitable for production. The guide that lays out this path is called "Link and bill a customer."